A product manager at a scheduling software company notices that her team spends more hours chasing broken agent tool calls than talking to users. Before proposing a change, she looks for an outside view on whether enforcing reply formats helps.

One such view comes from Chris Clark, COO of OpenRouter, quoted in Anthropic's November 14, 2025 announcement of structured outputs. That Claude Developer Platform feature conforms responses to a developer's JSON schemas or tool definitions. Clark said: "Structured outputs have become a really valuable part of the agentic AI stack." His reasoning was that "Agents constantly ingest and produce structured data, so Anthropic’s structured outputs close a real gap for developers." On results, he added: "Agent workflows run reliably, every time, and teams can focus on their customers rather than debugging tool calls." These are Clark's claims as a featured customer.